Two months and one month are the plain-language deadlines behind two contract findings. A contract that renews by itself each year, and can be cancelled only by telling the vendor two months ahead of the renewal date, has "Auto-renewal with 60-day notice." One under which the vendor deletes the customer's data within a month of cancellation, so that needed data must be exported beforehand, has "Data deletion within 30 days of termination." Anthropic's claude-for-legal repository gives these translations in the commercial-legal plugin's `stakeholder-summary` skill.